"What if we asked students to do things that were more tangible and relatable so they build a portfolio of real-world achievements in school?" The question describes a hoped-for move away from standardized schooling toward project-based learning. In that future, students could use AI to explore complex topics, take on ambitious projects and produce professional-quality work before leaving school. The vision, along with the belief that AI can help with the "intractable problem" of teacher burnout, belongs to Adeel Khan, whose team at MagicSchool is building toward it.